Tier 5 of the access ladder in Anthropic's Claude for Manufacturing plugin is a Zapier or iPaaS (integration platform) bridge. It is polled, so data is fresh to within minutes; build cost is low, and Zapier and you, the builder, maintain it. It is limited to exposed triggers and actions, carries a per-task cost, and puts another vendor in the data path. Tier 6 is screen-level automation (RPA). Its freshness varies, its build cost is high, you maintain it constantly, and it is fragile and often prohibited by vendor terms.